The specification in SEP-2149, the Model Context Protocol (MCP) proposal on group governance, consists of two parts. Group Governance is the first: it holds the rules that apply to all MCP Working Groups and Interest Groups, with lighter expectations for Interest Groups where appropriate. The Charter Template is the second: it is the structure that each group fills in to document its own mission, scope, leadership and operations. SEP-2149 (SEP stands for Specification Enhancement Proposal) was created on 2025-01-15 and is Final, so later changes are not reflected in it.